An eval case can mislead in several ways, and a per-case LLM auditor has a flag for each. Room for expert disagreement is marked `ambiguous`, while a wrong, incomplete or arguable reference is `gold_suspect`. When recall replaces the intended work, the flag is `answerable_from_memory`. A grader that rejects clearly right answers earns `grader_too_strict`, and one that passes clearly wrong answers earns `grader_too_lenient`. Shortcuts that satisfy the grader without solving the task fall under `trivially_cheatable`, and remaining problems go under `other`. Together these are the seven flags of the per-case auditor prompt.